Running Claude Opus 5.5 and Claude Fable 5.2 at fast speed on Microsoft Foundry takes both hosting options, because their fast mode lists do not overlap. Fast mode means the same model with faster inference, and Foundry offers it through the Messages API. Claude Opus 5.5 is the sole fast mode model when Foundry is hosted on Azure. Claude Fable 5.2 and Claude Mythos 5.2 are the only ones when it is hosted on Anthropic.